**How to prepare for and check an upgrade of the Zoom Video SDK for macOS**

These steps arrange the guidance in the macOS Video SDK versioning and compatibility reference that ships with the partner-built Zoom plugin for Claude, in the anthropics/knowledge-work-plugins repository. The guidance covers three moments: the life of a release, the time before a version jump and the time after it.

1. **During a release, leave integration and signing alone.** The reference advises keeping desktop framework integration and signing settings stable per release. Framework integration is the way the SDK's frameworks are wired into the app, and signing settings control how the app is code-signed.

2. **Before jumping versions, track deprecated APIs.** A deprecated API is one marked as no longer recommended for use. The plugin's reference says to track these from the reference pages ahead of a version jump, so this work comes before the new SDK goes into the project.

3. **Follow the changelog links out of the package.** The reference reports that changelog details are hosted externally and that the SDK package provides only pointer links. It classes this as drift to watch. Reading what changed therefore means opening those links, since the archive does not contain the details.

4. **After upgrading, revalidate two things.** The first is framework linkage, meaning that the app still links correctly against the SDK's frameworks. The second is app entitlements, the permissions declared for the signed app. The reference names both as items to revalidate after upgrades.